Item format, the kind of representation and the shape of a good wrong answer all depend on one early decision: whether a math standard is conceptual, procedural, application or Mixed. Verbs settle it. A standard asking students to compute, solve or work fluently is procedural; one asking them to understand, explain or represent is conceptual; "use … to solve real-world problems" signals application; covering two gives Mixed, with each item assigned to its aspect. This rule comes from `references/math.md` in Anthropic's `k12-check-for-understanding` skill, which has Claude record the result in the check's meta block.